A warehouse inventory service in Java builds its Claude request without complaint, then gets an error back once the request reaches the API. The only recent change was a Swagger annotation with a format name the developer made up:

```java
@Schema(format = "warehouse-sku")
public String sku;
```

The explanation lies in the two checks applied to structured outputs schemas. Local validation runs inside the Claude Java SDK when `outputConfig(Class<T>)` derives a JSON schema from a class, with no request sent. Remote validation happens when the API receives the request.

The local check looks for unsupported constraint keywords, but it doesn't examine the values given to constraints. An unsupported `"format"` value can therefore get through locally and still cause a remote error. The fix is to use a supported value, such as `"date"` on a date string, or to drop the format and explain the field with `@JsonPropertyDescription`.